A workbook that looks plain inside the conversation, with no visible color coding, typography or working formulas, is not necessarily missing them. Those elements may be in the Excel file and simply not displayed in chat. Downloading and opening the real file should come before any request for revisions, because the chat preview in Claude presents the basic structure of the table only.